A developer on a research desk tries to pile regional sales into one column per year, but the bars keep drawing over each other. The revenue-by-geography chart in Task 4 of the initiating-coverage skill (Anthropic's anthropics/financial-services repository) stacks North America, Europe, Asia-Pacific and Rest of World with successive `ax.bar` calls of width 0.6. Each layer's `bottom` argument is the cumulative sum of the layers below it, so it starts where they end.

```python
width = 0.6
x = np.arange(len(years_labels))
p1 = ax.bar(x, north_america, width, label='North America', color='#1f77b4')
p2 = ax.bar(x, europe, width, bottom=north_america,
            label='Europe', color='#ff7f0e')
p3 = ax.bar(x, asia_pacific, width,
            bottom=np.array(north_america) + np.array(europe),
            label='Asia-Pacific', color='#2ca02c')
```

Rest of World sits on the sum of all three. The title is "Figure 4 - Revenue by Geography (2020-2029E)", and the file is `chart_04_revenue_by_geography_stacked_bar.png`.